**Azure controls and the Claude apps Gateway compared**

Organizations running Claude in Microsoft Foundry have two sets of tools for governing its use, as Anthropic's page for the webinar "Claude in Microsoft Foundry: control the cost, prove the value" lays them out. The first is the set of Azure controls that the organization already has. The second is the Claude apps Gateway. The webinar's agenda promised to cover how far the first set reaches and where the second fits beside it.

| | Existing Azure controls | Claude apps Gateway |
|---|---|---|
| Role on the agenda | How far they take an organization | Where it fits alongside Azure controls |
| Areas named | Access, usage limits, visibility | Per-user identity, dollar caps, team attribution |

Anthropic positions the Gateway as something that works alongside Azure controls and adds to them. Its three additions are identity at the level of the individual user, caps expressed in dollars, and attribution to teams. These apply to developer tools running on Foundry, and Claude Code is the example Anthropic gives.

The same webinar page also addresses return on investment (ROI), which it describes measuring by connecting spend to outcomes. For developer teams, the outcomes it gives as examples are commits and pull requests. For API workloads, its example measure is cost per completed task.